A finance analyst at a startup sketched a simple rule for the team's Claude API usage: each smaller model is cheaper, quicker and a little less accurate, in neat steps. The engineers want to know if the rule holds.

Only the cost part did in the Claude Cookbook's latency eval (November 2, 2026). At medium effort, cost per task fell steadily with model size: $0.0377 on Opus 5.5, $0.0184 on Sonnet 5.5 (about 2x less) and $0.0023 on Haiku 5.5 (about 16x less). Accuracy and latency broke the pattern. Haiku 5.5 scored 96.0% against Sonnet 5.5's 94.4%, yet its median task took 4.0s against Sonnet's 3.5s, and its 90th-percentile task took 12.2s against Opus 5.5's 11.8s.

The analyst can expect cost to follow model size, but speed and correctness need measuring per model and effort level on the team's own eval.